**Q: Can the old QuickBooks connector tell me who hasn't paid yet and where my revenue is coming from?**

It covers both. "[Retiring] Intuit QuickBooks", the QuickBooks connector for Claude that stops working in January 2027, uses A/R and A/P aging for the first part. A/R (accounts receivable) aging shows who owes your business money, and A/P (accounts payable) aging shows which bills are coming due. For the revenue question, the connector breaks down sales either by customer or by product, which its listing presents as the way to find what is driving revenue.